**Does 0 mean "no limit" for tool output in session transcripts?**

I want as much tool output as possible from a Claude Compliance API transcript, so I set `tool_result_max_bytes=0`. It returned an error.

**Answer:** Zero isn't an accepted value, and it returns a 400 `invalid_request_error`. The truncation parameters `tool_use_input_max_bytes` and `tool_result_max_bytes` each take a positive byte count or `-1`. Passing `-1` selects the server maximum, which is what you're after. The rule is the same on both transcript endpoints, for local sessions (run on users' machines) and remote sessions (run in the cloud):

```text
GET /v1/compliance/apps/sessions/local/{session_id}/messages?tool_result_max_bytes=-1
GET /v1/compliance/apps/sessions/remote/{session_id}/messages?tool_result_max_bytes=-1
```

To set a cap of your own, send a positive number of bytes.